**Why Claude Code plugin keys belong in every managed source**

An organization that deploys both server-managed settings and a `managed-settings.json` file should repeat its Claude Code plugin keys in both, and in any MDM policy as well. A Claude Code session may start without the server-managed settings, and the default behavior is to read most keys from only one managed source. Claude Code picks that source by rank, placing server-managed settings highest, MDM policies second, and the managed settings file last.